**Two conditions for a `ui/open-link` bypass**

A `ui/open-link` request from the MCP App of a directory connector, meaning one published in Claude's Connectors Directory, skips the **Open external link** modal only when two conditions hold together. First, the destination is on the connector's allowlist. Second, the request is sent after a real user gesture in the app, such as a button click. Meeting one condition without the other doesn't bypass the modal.